Consider a tool that sends an email. If Claude's response later turns out not to match your schema, you'd want the email unsent, and the beta SDK tool runner normally skips the calls of such a turn (stop reason `schema_enforcement_failed`, on models later than Claude 5.5). One Python and TypeScript setting breaks that protection, because a complete call can run before the turn stops. Keep `runToolsEagerly` (TypeScript) or `run_tools_eagerly` (Python) off for any tool with side effects.